Tired of maintaining a different default model for each cloud, the makers of a slide-deck outlining plugin want a single choice. The plugin plans at high effort, then polishes bullets at low effort without disturbing the prompt cache.

Claude Opus 5.5 is that choice. The plugin depends on per-message effort, a Messages API beta, and Opus 5.5 is the only model on every platform's list: the Claude API, Google Cloud (Anthropic managed and Google managed), Microsoft Foundry (hosted on Anthropic and on Azure), Amazon Bedrock, Amazon Bedrock (`bedrock-runtime`) and Claude Platform on AWS.

The change itself is one appended message:

```json
{"role": "system", "content": [], "output_config": {"effort": "low"}}
```

Send `mid-conversation-output-config-2026-07-01` as a beta header, except on `bedrock-runtime`, which takes it in the body's `anthropic_beta` array. Managed Agents does not offer the feature.